**Pull request description: add `revoke` to the Java admin tool for Claude Tag Bundles**

**Summary.** The new command removes repositories from a Bundle with Update Bundle Repositories in the Claude Tag API (beta, for Claude Enterprise organizations only).

**Why it always sends both lists.** A read shows a repository with write access only in the write access list. If someone also gave it read-only access in claude.ai, that grant is invisible until the write entry is removed, and then the repository appears as read-only. Sending `repositories` and `readOnlyRepositories` together, both without the repository, removes both kinds of access.

**Emptying a list.** `revoke --all` passes `List.of()` for each list. In the JSON body, an empty list or `null` clears a list, while leaving the field out changes nothing. Equivalents elsewhere are `[]`, `[]string{}` in Go, and the CLI flags `--repository '[]'` and `--read-only-repository '[]'`.

**Output wording.** The tool prints "removed from Bundle lists" and never "access ended". Sending both lists closes one of four ways Claude can keep access. Three remain:

1. Another of the session's Bundles may grant write access.
2. A running session keeps what it already copied, and the update reaches running sessions only after a delay.
3. The Bundle keeps access that the lists leave out, even with both cleared.

**Follow-up notice.** For the third case, the tool tells the operator to check claude.ai for personal account repositories, a GitHub Enterprise host on a port other than 443 or set up twice, a disconnected GitHub organization, and repositories that the GitHub App stopped reaching.

**Out of scope.** Adding `owner/*` drops access to repositories that the GitHub App stopped reaching in that GitHub organization. `revoke` doesn't do this, because that entry grants write access.